**`requireCoworkFullVmSandbox`, `disableDeploymentModeChooser` and `deploymentMode`**

These are Capabilities keys in the managed configuration of Claude Desktop on 3P, the third-party deployment of the desktop app. `requireCoworkFullVmSandbox` is named "Require full VM sandbox" in the app, `disableDeploymentModeChooser` is named "Disable Claude.ai sign-in", and `deploymentMode` is named "Deployment mode". None of the three has the Admin Console badge, the mark for keys that also work with that deployment type. They can be set in an MDM profile or the local configuration file, or returned from a bootstrap server, unless a label on the key says otherwise.